**Change ticket: move the research service to an EFS workspace**

*Platform:* Claude Platform. *Feature:* Enterprise Frontier Safeguards (EFS), in beta, which provides Zero Data Retention for eligible organizations on Claude's most capable models. *Precondition:* the organization is eligible and has accepted the terms.

**Goal.** The research service moves to EFS. The support bot and the internal tools stay where they are.

**Work items**

| Item | Reason |
|---|---|
| Create a workspace for the research service | EFS applies per workspace, so partial adoption needs separate workspaces. |
| Set up customer-owned storage | EFS needs a bucket in our cloud account to receive Sealed Safety Data, meaning prompts, responses and model reasoning encrypted in Anthropic's format. |
| Choose the encryption key | We propose a customer-managed key, which we hold in our own key management service. It is the recommended option for EFS. Such a key also works with Anthropic-managed storage. |
| Swap the service's credential | A request goes to the workspace that its Developer API key or workspace ID identifies. The service must send the key or ID of the EFS workspace. |

**Impact on other services.** None from creating the workspace. The current workspaces and their Developer API keys are left as they are.

**Risk.** If the research service keeps its old Developer API key, its requests keep using the old workspace and are not on EFS.

**Notes for approvers.** Our team can't read Sealed Safety Data, even in our bucket. Anthropic doesn't charge for EFS, but our cloud provider bills storage, reads, writes and egress. Data that features store for themselves, such as Files API uploads, is not covered. No protected health information may be sent to the workspace, because EFS is not HIPAA-eligible.